# Self-test: deploying a certificate from a newly added CA on an MCP tunnel

These exercises cover a Claude Enterprise MCP tunnel that uses your own certificates, issued by your certificate authority (CA).

**1. An Owner has just added your CA, and the fingerprints match. May you deploy at once?**
Not yet. Wait 1 minute, since a new CA can take time to apply.

**2. Write the commands that check the server certificate and its key.**
Run them with OpenSSL 3 where `ca.crt`, `tls.crt` and `tls.key` are stored, and substitute one of your routes' hostnames for `docs.abc123.tunnel.anthropic.com`.

```bash
openssl verify -CAfile ca.crt -no-CApath -no-CAstore -x509_strict -purpose sslserver \
  -auth_level 2 -verify_hostname docs.abc123.tunnel.anthropic.com tls.crt
openssl x509 -in tls.crt -noout -ext subjectAltName
[ "$(openssl x509 -in tls.crt -noout -pubkey)" = "$(openssl pkey -in tls.key -pubout)" ] && echo "key matches"
```

**3. You see `tls.crt: OK` and correct `DNS:` entries. The third command asks for a passphrase and then prints `key matches`. Is that a pass?**
No. The key result counts only with no passphrase prompt, and all three results are required. Compare both certificates with the certificate requirements, and issue a server certificate that passes.

**4. The second command shows the wildcard for your tunnel domain instead of individual hostnames. Is that acceptable?**
Yes. Either each route's hostname or that wildcard may appear as a `DNS:` entry.

**5. After deployment, what renews this certificate?**
You do. No job renews a server certificate that you issued, and requests fail at expiry. Checking that renewal runs is the task for the other option, in which the setup component issues the server certificate.